**Advantages of a dedicated Agent Skills activation tool**

A dedicated activation tool, such as `activate_skill`, takes a skill name and returns the Agent Skill's content, and it offers five advantages over raw file reads. It controls what is returned, for example stripping or preserving the YAML frontmatter of `SKILL.md`. It can wrap the content in structured tags so the content is identifiable during context management. Bundled resources such as `references/*` can be listed alongside the instructions. The tool can also enforce permissions or prompt for user consent, and it can track activation for analytics.